**Does an hour of running time add to a session's cost?**

Not with default settings. A self-hosted Claude Managed Agents server values session running time at zero US dollars per hour when it computes cost for session budgets. An operator who wants time to count supplies an hourly dollar figure, and in the settings file that figure goes in quotes, such as `"1"`. The key to change is `pricing.session_runtime_per_hour`, whose environment variable is `CMA_PRICING__SESSION_RUNTIME_PER_HOUR`.